**How do I add more seats to a Claude Team plan, and when do we get charged?**

Sign in with an Owner or Primary Owner account, since only those roles can purchase seats, and then:

1. Open Organization settings > Organization and access.
2. Under "Total seats," click "Manage."
3. In the "Seat breakdown" modal, click "Add or change seats."
4. Click "+" beside the type you want, Standard or Premium.
5. Click "Next" to review the purchase details and billing impact.
6. Check the confirmation box and click "Confirm & purchase."

The charge happens immediately, prorated according to your billing cycle. If you only want to upgrade an existing member and a Premium seat is already free, skip the purchase and reassign them in Organization settings > Members.